# Porting guide: keeping prompt cache checks when a Claude service changes language

Moving a Claude API service to another SDK usually means rewriting the code that builds `tools`, `system` and `messages`. Prompt caching depends on the exact bytes that this code renders, and any change to prompt assembly calls for a fresh look at the response `usage` fields. Verification done at the original setup does not carry over.

**1. Translate the accessor.** The count of tokens served from cache is spelled differently per language:

| SDK | Expression |
|---|---|
| Java | `.usage().cacheReadInputTokens()` |
| Go, C# | `resp.Usage.CacheReadInputTokens` |
| PHP | `$message->usage->cacheReadInputTokens` |
| Python, TypeScript, Ruby, Rust | `response.usage.cache_read_input_tokens` |

**2. Port the test along with the code.** A standing check beats a single manual look. Send one request twice in an integration test and assert that the second response read from cache. In Go, with `resp` holding the second response:

```go
if resp.Usage.CacheReadInputTokens == 0 {
	t.Fatal("second identical request read nothing from cache")
}
```

Monitoring on the usage fields serves the same purpose in production.

**3. Check the prompt-size metric.** `input_tokens` covers only the uncached part of a prompt. A dashboard that reports prompt size must sum `input_tokens`, `cache_creation_input_tokens` and `cache_read_input_tokens`; otherwise a long, well-cached session looks tiny.

**4. If the test fails, compare bytes.** Zero reads across repeated requests with supposedly identical prefixes indicate a silent invalidator, an unnoticed difference in the prefix. Capture the rendered prompt from two requests and diff them to find it.